Hana is connecting a veterinary clinic's appointment calendar to Claude through the Messages API. Her lookup code can't run without a date, while the vet's name is just a filter. She had planned to explain all of this in a code comment, which Claude would never see.

The place for it is `input_schema`, the part of a tool definition that lists the tool's parameters in JSON Schema. Each parameter gets a name, a type, and its own description. The `required` list says which parameters must be given.

```json
"input_schema": {
  "type": "object",
  "properties": {
    "date": {
      "type": "string",
      "description": "Appointment date in the format YYYY-MM-DD."
    },
    "vet": {
      "type": "string",
      "description": "Name of the vet. Omit to include all vets."
    }
  },
  "required": ["date"]
}
```

Here `date` appears in `required` and must be supplied. `vet` is left out of that list, so it can be omitted.